A job that demands judgment and also runs very often is costly on a large model. Anthropic Japan business development representative Shahboz Ibragimov faced this with Henji, the agent that drafts his customer email replies: it matches Sabaki in the judgment required but runs more frequently than the rest of his fleet, making Opus on every run the priciest choice. His October 2026 setup put Henji on the smaller Sonnet, which consulted Opus only at decisions it could not settle alone. Claude Managed Agents calls this the advisor strategy.